**`state` and PKCE in the Zoom plugin's OAuth guide**

The state-parameter guide in the Zoom plugin's OAuth skill recommends using `state` and PKCE together for maximum security. Each covers a different threat. `state`, a random value stored by the app and checked in the callback, provides protection against CSRF (Cross-Site Request Forgery). PKCE, which uses a `code_verifier` and `code_challenge` pair, protects against interception of the authorization code. The guide belongs to the partner-built Zoom plugin for Claude in Anthropic's knowledge-work-plugins GitHub repository.